**Terraform apply finished for my EFS bucket. Is there a second file for the IAM roles?**

No, the roles already exist. When you set up Enterprise Frontier Safeguards (EFS, beta) customer-owned storage on Amazon S3 with the Terraform setup file from the Claude Console, the apply that builds the bucket and its KMS key also builds every IAM role that Anthropic uses to reach the bucket. CloudFormation behaves the same way: deploying the stack creates all the roles along with the bucket and key. With either tool you have no extra command to run. Creating the roles yourself is part of the **Your own tooling** route.